**Q: Doesn't the package tracking example in the email agent demo use a single listener for all shipping mail?**

It uses two, each with its own job. In the Package Tracker example of the UI State and Components Specification for the email agent demo (anthropics/claude-agent-sdk-demos, a design spec rather than shipped behavior), listeners are scripts that update state from emails. `shipping-notification-listener.ts` detects shipping emails and adds them to the tracker, while `delivery-update-listener.ts` updates status from carrier emails. The state ID is `package_tracker`. It is shown through `package-timeline.tsx`, `delivery-map.tsx` and `package-list.tsx`. For manual changes, `mark-delivered.ts` marks a package delivered, `report-package-issue.ts` reports one missing or damaged, and `track-package.ts` adds a tracking number by hand.